**I've never added a widget before and I'd love a Claude one on my iPhone's Home Screen. Could someone walk me through it?**

Sure. The Claude widget comes with Claude for iOS and is available on iOS 18 and above.

1. On the Home Screen, touch and hold an empty area or an existing widget until the apps jiggle.
2. Tap Edit in the upper-left corner.
3. Tap Add Widget.
4. Search for Claude and select it.
5. Tap Add Widget again.
6. Tap Done.

You'll then have buttons for starting a new chat, opening the app in dictation mode, and taking a photo to share with Claude. Interactions you start from the widget count toward your usage limit.